At an architecture-software firm, someone clicks through the Claude Console every time an experimental workspace needs tighter or looser caps. The infrastructure team wants those edits to come from its provisioning scripts.

The Rate Limits API handles writes as well as reads. A rate limit group is a set of limits shared by some models or a feature such as batches, and one request sets or clears the workspace's limits for one such group:

```
POST /v1/organizations/workspaces/{workspace_id}/rate_limits/{rate_limit_id}
```

The `workspace_id` picks the workspace and the `rate_limit_id` picks the group, so adjusting two groups takes two requests. Because the endpoint belongs to the Admin API, the script needs Admin API credentials rather than a workspace key. One exception matters before the team writes code: on Claude Platform on AWS, setting workspace rate limits is not available.